**What a `Read(...)` deny rule blocks**

A `Read(...)` deny rule in Claude Code stops more than reading. It also blocks the Edit and Write tools on the same path, and that includes creating a new file there.

```
Read(~/secrets/**)
```

The reason is that Edit and Write both change content that Claude has to be able to read back. One version condition applies: for the Write tool, this `Read` deny check requires Claude Code v2.1.228 or later.